The highest possible quality, combined with a move toward zero interactions with developers, is the aim that Rodrigue Schäfer, Vice President of Platform at Delivery Hero, stated in a Claude case study. In his account, the change request itself has become the primary interface for the company's software delivery, so engineers can "lead with intent rather than code" and focus on high-level innovation and complex problem-solving. He attributed the shift to embedding agentic engineering through Herogen, Delivery Hero's autonomous software delivery agent.